When an organization's Inference hooks policy blocks a request, the error a user sees can end with text written by an administrator. To find that wording in the Claude Compliance API activity feed (`GET /v1/compliance/activities`), open the `inference_hooks_config_updated` activity and read `deny_message`, which reflects the configuration after that change. Null and the empty string are different states. The first shows that the built-in default message applies, while the second shows that the administrator deliberately saved an empty message, so nothing gets appended.